Finding reviews of a camera is a search job, and pulling the text of one review page is a retrieval job. The Claude API has a server-side tool for each. Searching calls for the web search tool, named `web_search`; retrieving content calls for the web fetch tool, named `web_fetch`. A task involving both jobs lists both tools in the same request. A search-only request declares just this entry:

```json
{ "type": "web_search_20260318", "name": "web_search" }
```